**Process note for accounts payable: paying Claude API invoices by bank transfer**

This note covers an organization on a paid Claude API usage contract that pays Anthropic by bank transfer. Such an organization receives a usage invoice from Stripe at the end of every calendar month, covering API calls, playground chats, and other services on the account. The routine below is built around three constraints.

**Update billing details before the invoice is issued.** The name, address, and tax information on an invoice are copied from the billing details in effect at the moment of issue. Anthropic can't correct an invoice afterward, because issued invoices can't be changed. When the company moves office or its tax information changes, make the edit in Console Settings > Billing ahead of the month-end invoice. An edit made after issue appears only on future invoices.

**Transfer the exact amount.** The payment must match the invoice amount exactly. A transfer that is a few cents short isn't applied at all, and the invoice stays past due until the rest of the money arrives. Copy the figure from the invoice's "Amount due" line, and don't round it down.

**Allow for processing time.** After the full amount is received, the invoice is marked paid automatically, which can take around five business days. A past-due status within that window can simply mean that processing hasn't finished, so the status check belongs about five business days after the full amount arrives.